**Q: I thought the 4D framework was a thing for teachers designing courses. Does the student course on Claude Academy use something else?**

No, it uses the same framework. AI Fluency for students takes the 4D framework, made up of delegation, description, discernment, and diligence, and applies it to student life. The difference between the two Claude Academy courses lies in where the framework is put to work. AI Fluency for educators applies it to course design, learning materials, and teaching practice. AI Fluency for students applies it to a student's own situation, with the aim of building skills for learning, career planning, and academic success through responsible AI collaboration.